# Troubleshooting an MCP App that behaves differently than expected

An MCP App is an interactive HTML interface returned by a Model Context Protocol (MCP) server and rendered by a host inside the conversation. Several apparent bugs can follow from how MCP Apps are designed.

**The interface appears in one client and not in another.**
MCP Apps is an extension to the core MCP specification, so support among hosts differs from client to client. Check the MCP client matrix to see whether the client in question supports MCP Apps.

**The app cannot read the host's cookies or local storage.**
This is intended. Every MCP App runs in a sandboxed iframe, and the sandbox blocks reads of the host's cookies and local storage.

**Code that touches the parent page fails.**
The same sandbox denies access to the parent window's DOM, prevents navigation of the parent page and prevents script execution in the parent context. Its purpose is to keep apps from escaping to access the host or user data. Anything the app needs to exchange with the host has to travel through the postMessage API, which carries all app-to-host communication.

**A tool call from the app does not go through.**
The host controls which capabilities an app can access, and a host might restrict the tools that an app is allowed to call. Find out whether this host permits the tool.

**The `sendOpenLink` capability is unavailable.**
A host might disable `sendOpenLink`. The decision belongs to the host and not to the app, so the capability may be present in one host and switched off in another.